**Running Poptin email campaigns and popups from Claude**

Someone who wants to handle email marketing campaigns in Claude, and also look after the popups and forms they keep in Poptin, can find a plugin for that purpose in the Claude marketplace. It brings campaign work and popup and form management with Poptin into Claude. The plugin's full name is "Email Marketing & Pop Ups - Poptin", and its page is claude.com/marketplace/plugins/poptin.